The `/hookify` command of the hookify plugin starts its conversation analysis by having Claude use the Task tool with these fields, followed by a prompt:

```
"subagent_type": "general-purpose",
"description": "Analyze conversation for unwanted behaviors",
```

The prompt directs the agent to read user messages and identify four signals: explicit requests to avoid something ("don't do X"), corrections or reversions in which the user fixes Claude's actions, frustrated reactions ("I didn't ask for that"), and repeated issues.